**Q: What do `start.sh` and `on-work.sh` each do in the claude-quickstarts self-hosted Docker demo, and how can I put resource limits on the containers?**

`start.sh` builds the Docker image and then execs the poller:

```sh
ant beta:worker poll --on-work on-work.sh
```

It takes the environment ID from `claude-lock.json` and the environment key from `.env`. The poller calls `on-work.sh` once per claimed work item. That script runs an attached per-session container with `--rm` and returns when the container exits. For limits, use `SANDBOX_DOCKER_RUN_ARGS`, which adds flags to the `docker run` command. Resource limits and networks are the uses that the demo's README names for it.